**Q: For a Monte Carlo run with the `creating-financial-models` skill, I assume I just give a distribution for each uncertain variable and nothing more. Correct?**

Not quite, since distributions are one of three required inputs. Monte Carlo simulation in `creating-financial-models`, a custom skill in Anthropic's claude-cookbooks repository, models uncertainty in key inputs by running thousands of scenarios with probability distributions. It asks for probability distributions for the uncertain variables, correlation assumptions between variables, and a number of iterations. The iteration count is typically 1,000 to 10,000. The skill's own example prompt falls inside that range: "Run a Monte Carlo simulation on this acquisition model with 5,000 iterations".